Check which Docker you run before touching ownership of the token signing key in a Compose deployment of self-hosted Claude Managed Agents. With rootless Docker, or with Docker Desktop on macOS, leave ownership alone. In every other case, hand the agent identity key directory and its contents to root: change to the directory that contains `agent-identity` and run `sudo chown -R root:root agent-identity`.